Helping finance teams "shape what happens next" is the purpose that one FP&A (financial planning and analysis) vendor in the Claude marketplace gives for its product. That vendor is Cube, which labels its product an agentic FP&A platform. The wording is the company's self-description and appears in its marketplace entry on claude.com, titled Cube Software.